**Q: I found `compact_20260112` in some older code. Is that the flag I set for on-demand compaction?**

No, `compact_20260112` identifies threshold compaction, which is a different feature. On-demand compaction is a beta feature of the Claude Messages API in which your application decides when the conversation is summarized, and its required beta header is `compact-2026-09-04`. Send that header along with this request parameter:

```json
"compaction": {"type": "summarize"}
```

The response holds a single signed `compaction` block in place of a reply. Every later request that carries the block needs `compact-2026-09-04` too. Keep the two features apart, because threshold compaction can't run on a request that carries a signed block, and `compaction` can't share a request with `context_management`.